**Decision guide: does a request belong to the testdino-manual-tests skill?**

The TestDino plugin in the anthropics/claude-plugins-community GitHub repository contains a skill, `testdino-manual-tests`, that instructs Claude on working with manual QA content in TestDino. Three questions show whether it applies and how the work begins.

**1. Is the request about cases and suites, or about a run?**
The skill is meant for creating, updating or browsing manual test cases and suites. Its description adds the words "not execution runs." A request about a manual execution run belongs to a separate workflow and should go to TestDino's manual-run tools.

**2. Does it resemble one of the skill's listed good requests?**
The skill gives four:

| Good request | Concerns |
|---|---|
| create a manual test case | a new case |
| update preconditions or steps | an existing case |
| list manual cases in a suite | browsing |
| create a new manual test suite | a new suite |

A user who says "add a suite for checkout" matches the fourth row. One who says "show the manual cases in the checkout suite" matches the third.

**3. Is the `projectId` known?**
If it is not, the first step of the skill's preferred flow is to call the TestDino `health` tool. According to TestDino's README, that check returns the `projectId` values that can be used in follow-up prompts, along with the user's identity and the connector scope. When the `projectId` is already known, the condition for that step is not met and the flow continues with suites and cases.